**My manager likes paper copies. If she prints a dashboard made with /build-dashboard, does anything change?**

Yes, the `/build-dashboard` skill in Anthropic's Data Analyst plugin includes an `@media print` block with five adjustments. The body background turns white, and the container's max-width, 1400px on screen, is removed. The filters are hidden with `display: none`. Charts are kept from splitting across pages by `break-inside: avoid`. KPI cards, the headline-number tiles, lose their shadow and get a thin `1px solid #dee2e6` border in its place.

```css
@media print {
    body { background: white; }
    .dashboard-container { max-width: none; }
    .filters { display: none; }
    .chart-container { break-inside: avoid; }
    .kpi-card { border: 1px solid #dee2e6; box-shadow: none; }
}
```